**Q: How does the Orshot connector keep what Claude produces consistent with our branding? And where would photos come from if we don't have our own?**

Brand consistency in the Orshot connector comes from your brand kit, which holds five kinds of assets: colors, fonts, images, videos and audio. Orshot's listing in the Claude marketplace describes the kit as the way to keep everything on brand, and it is also where soundtracks for rendered video come from. For material you don't already have, Claude can pull free stock photos and free stock video straight into your designs. A design can therefore draw on your own brand assets and on stock media that Claude brings in through the connector.